Learners who want to test themselves on the Model Context Protocol (MCP) after working through Claude Academy's "Model Context Protocol: Advanced Topics" course have a quiz at the end, named "Assessment on MCP concepts". The course also closes with a completion badge. Both the quiz and the badge sit in the last section, which carries the heading "Assessment and next steps".